The "OAuth endpoints and parameters" reference of Claude Platform holds the material that signing in with Claude (beta) shares with Linked billing: endpoints, client authentication, token requests, lifetimes, redirect URI rules and definitions of terms. The billing scopes for Linked billing are listed there too. For a sign-in request, that reference yields to the sign-in-specific rules wherever the two disagree. Refresh is one such case: its refresh rules cover billing connections only, and sign-in has refresh rules that replace them.